`adata.raw.to_adata()` is the call that the scvi-tools troubleshooting guide in Anthropic's bio-research plugin uses to recover raw data when the AnnData matrix `adata.X` has been normalized. It applies only if the object has a `raw` attribute that is not None. Before recovering anything, the guide prints the maximum of `adata.X` and tests whether its values are integers, since scvi-tools needs integer counts.

```python
import numpy as np
print(f"X max: {adata.X.max()}")
print(f"Contains integers: {np.allclose(adata.X.data, adata.X.data.astype(int))}")

if hasattr(adata, 'raw') and adata.raw is not None:
    adata = adata.raw.to_adata()
```